**My lab kept months of work in the Claude Science desktop app, and I assumed it all got wiped when the app shut down. Is any of it recoverable?**

Your saved work wasn't wiped. When access to the standalone Claude Science desktop app ends, the work saved in it isn't deleted. Access ended on December 16, 2026, or January 8, 2027 for Enterprise, but those dates marked the end of access to the app, not the deletion of what you saved. Claude Science now lives in Claude, and you can bring your saved work over by going to claude.ai/move-claude-science. Anthropic also has a migration FAQ that covers the move.